**Q: Battlecards are part of the competitor skill in Anthropic's Marketing plugin, aren't they? And where does keeping our terminology consistent fit?**

Yes, battlecard creation is part of the `competitive-analysis` skill. That skill also covers competitive research methodology, messaging comparison, content gap analysis and positioning.

Terminology belongs to a different skill, `brand-voice`. It covers brand voice documentation, voice attributes, tone adaptation, style guide enforcement and terminology management.

These are two of the five skills in the Marketing plugin, which is published in Anthropic's GitHub repository anthropics/knowledge-work-plugins.